Not every accessor method is named in the conventional getter style. That matters for Claude structured outputs in the Java SDK, which generates a JSON schema from your class and, for `private` fields, works out property names from their `public` getters. A conventional pair needs nothing more: a `private` field `myValue` with `public getMyValue()` becomes the `"myValue"` property. An accessor with an unconventional name has to be marked instead, and the marker is the Jackson annotation `@JsonProperty`:

```java
static class Label {
    private String text;

    @JsonProperty
    public String text() {
        return text;
    }
}
```